**How one product manager's work changed: a sequence of stages**

Jess Yan, product manager for Claude Managed Agents, recounts her work changing in roughly this order.

**Most of her career.** Product management, as she sees it, mixes craft and alignment, and alignment filled her weeks: cross-functional meetings, status reports and ticket backlogs.

**Working with Claude.** She became able to pressure test ideas, automate workflows and get unstuck, which gave her real time for craft with users and her team.

**Developing Managed Agents.** Her team built with its own primitives and, from what it learned, reshaped API abstractions and Claude Console UX several times. Yan says a doc review lasting multiple weeks would never have surfaced those changes, and user feedback would have raised them too late. Debates over API shapes and raw curl requests against the bare-metal experience continued alongside the prototyping.

**Prototypes become working tools.** Initially meant only for shaping the product, the prototypes began evolving her daily work. She names two benefits: building against her own product lifts the ceiling on what she can imagine shipping next, and after a product is live the same skill automates the long tail of operational work that once stalled in her backlog. Her adoption analytics agent is one of the agents she now builds. It queries internal databases, to which it has persistent access, uses skills for understanding the data schemas, surfaces outliers and patterns, and draws on memory of prior runs to extend earlier findings.

**Her suggested next step.** Product managers who have not built an agent should start there, she advises, since the experiments and tools they have wished for are a single prompt and a few API calls away.